Genealogy hobbyists paste transcribed family letters into a research app, and the app shows a size meter before anything is submitted. The meter divides the character count by a number the Java developer picked by feel, and nobody trusts it.

Token counting on the Claude API replaces the guess. Tokens are the units in which a model's input is measured. In the Claude Java SDK, build a `MessageCountTokensParams` with the model and the messages, pass it to `client.messages().countTokens(...)`, and call `.inputTokens()` on the result, which gives a `long`.

```java
import com.anthropic.models.messages.MessageCountTokensParams;

long tokens = client.messages().countTokens(
    MessageCountTokensParams.builder()
        .model("claude-opus-5-6")
        .addUserMessage(letterText)
        .build()
).inputTokens();
```

The parameters class is separate from `MessageCreateParams` and lives in `com.anthropic.models.messages`. The meter can display `tokens` directly.